**How the `@zoom/rivet` package is organized**

Rivet is Zoom's JavaScript package, published as `@zoom/rivet`. The GitHub repository anthropics/knowledge-work-plugins holds a partner-built Zoom plugin, which is a Claude plugin for planning, building and debugging Zoom integrations. One of its skills, rivet-sdk, includes a reference file called the Rivet Reference Map. That file collects Rivet's documentation links, modules, API shapes and sample repositories in one place.

The map takes its list of modules from the package's TypeDoc module index. There are seven:

1. Accounts
2. Chatbot
3. Meetings
4. Phone
5. Team Chat
6. Users
7. Video SDK

According to the map, these modules tend to follow a common layout. In the names below, the asterisk stands for the part of the name that varies. A module generally exposes one or more `*Client` classes, a wrapper class named on the pattern `*Endpoints`, and an `*EventProcessor`. It also generally exposes two receivers, `HttpReceiver` and `AwsLambdaReceiver`, along with shared surfaces for options, types and errors. The map qualifies this list with the word "generally", so it describes the usual case and does not guarantee that all seven modules are identical.

Calls to the endpoint wrappers follow one pattern:

```
client.endpoints.<group>.<operation>({ path, query, body })
```

Here `<group>` and `<operation>` are placeholders for real names. The call takes a single object as its argument, and the keys that the pattern shows are `path`, `query` and `body`.